# Worked Example: A Zoom Call That Works Only on the Developer's Account

A developer's Zoom integration makes a REST call successfully on her own account, yet the same call fails for another account. The Token and Scope Troubleshooting guide in the Zoom plugin, a partner-built Claude plugin in Anthropic's knowledge-work-plugins repository, gives her a way to narrow the cause.

She starts with evidence from the failing account, because the guide treats token scope errors as specific to an endpoint. She writes down the HTTP method and path in the form that the guide illustrates with `GET /v2/users/me/token?type=zak`. Next she saves Zoom's entire error response body. She also copies the token's `scope` string, the permissions granted to the token, which the guide asks for whenever it is present in the token response.

With those in hand she works through the four usual explanations that the guide gives for "works on my account":

1. The other account may be on a different plan or have different features enabled.
2. An admin role or privilege may be missing.
3. The endpoint may require an `:admin` scope while the token has only a user scope.
4. The call may use the wrong `me` semantics for the app type.

The saved `scope` string bears directly on the third possibility, and the recorded path shows whether `me` is involved in the fourth, as it is in the guide's example path.

One further check comes from the guide's list of common fixes. Some endpoints cannot be used with some token types, so she confirms that the endpoint she is calling actually supports her app's type.